**Q: I've heard the voice check in the Marketing plugin's brand review just gives a general verdict on whether a piece sounds on-brand. True?**

That understates it. The Voice and Tone check in the `brand-review` skill, part of Anthropic's Marketing plugin, tells Claude to flag the specific sentences or phrases that deviate and to explain why each one does. The check, which applies when brand guidelines are configured, asks three questions. Does the content match the defined brand voice attributes? Is the tone appropriate for the content type and the audience? Are there shifts in voice that feel inconsistent? The instruction therefore calls for sentence-level findings with reasons attached, not only an overall impression.